**How do I pick out the Claude Tag settings that a channel overrides for itself, as opposed to the ones it gets from its workspace?**

Check the source type. Read the channel through the Claude Tag API (beta, Claude Enterprise organizations only) with `include_inherited` set to `true`, then look at each entry in `sources`. Type `slack_channel`, accompanied by `slack_channel_id`, marks the channel's own value. Type `slack_workspace`, accompanied by `slack_workspace_id`, marks a value inherited from the workspace.

```json
"enabled": {
  "type": "slack_workspace",
  "slack_workspace_id": "slws_011CZkZnWa7xPc3uJfZe5LgT"
},
"model": {
  "type": "slack_channel",
  "slack_channel_id": "slch_011CZkZmRt4vNq8sHbYw2KdX"
}
```

With `enabled: false` in `settings`, this means the workspace turned Claude off, while the channel chose the model itself.